**Briefing: AI-accelerated risk for organizations with no security team**

*Who this covers.* Most of Anthropic's article "Preparing your security program for AI-accelerated offense" assumes a dedicated security function. It also addresses small organizations, solo developers and open-source maintainers who have none. Anthropic says these groups face the same risks from AI-accelerated attacks, but that the actions open to them are simpler.

*The four actions.* Anthropic lists turning on automatic updates, preferring managed services over self-hosting, using passkeys or hardware security keys, and enabling the free security tooling on the code host.

*Top priority.* Automatic updates should be switched on for the operating system, the browser and every application that offers them. Anthropic calls this "the single most effective action available" and notes that it needs no ongoing effort.

*Infrastructure.* A managed service is one that a provider runs for the customer. When a provider with its own security team operates the database, authentication and email, the work of patching moves to that provider. On cost, Anthropic says such a service is almost always cheaper than a single incident.

*Code hosting.* Anthropic names three GitHub tools: Dependabot, secret scanning and CodeQL. According to the article, they are free for public repositories, enabling them takes minutes, and they catch a meaningful share of what enterprise tools catch.